In-house litigation counsel whose matters are mostly run by outside firms can have weekly emails drafted that ask those firms for a status update. In Anthropic's claude-for-legal repository on GitHub, the Litigation Counsel Plugin, whose directory name is `litigation-legal`, handles this with the `/litigation-legal:oc-status` command, where "oc" stands for outside counsel. The status-request drafts that the command writes are stored in a folder called `oc-status/`.